**14% or 43%? I've seen both for the elapsed-time clock on HLE.**

*One of them has to be wrong.*

Both are right, because they measure different things. Anthropic added a "time matters" sentence and an elapsed-time clock to a single Claude Opus 5.5 agent at `medium` effort on the Claude API and ran Humanity's Last Exam (HLE). The typical-question figure is the median of the per-question ratios, and it shows 14% less time at 9% lower cost. The averages moved much further, with time down 43% and cost down 37%, because the changes cut a few very long questions short.

A team configuration, a lead able to start same-model helpers, saw little effect: its typical-question time changed by 3% or less, and its score didn't change clearly.